**Q: I operate our self-hosted Claude Managed Agents servers. What's the order of work to turn on workload authorization grants, and is it a one-time job?**

You repeat it once for each MCP server. For this beta feature, which gets each agent an OAuth access token, the operator's sequence is:

1. Have the owners of the authorization server and the MCP server set up their servers to accept grants.
2. Check that the standard steps fit your server.
3. In the settings file, allow the hosts and list the authorization server.
4. Check all host entries.
5. Restart your servers.

Before step 3, both owners must confirm that no port needed for grants has a service that trusts requests from your network.